Fast mode for Claude Fable 5.2 and Claude Mythos 5.2 is priced at $16 USD per million input tokens and $80 USD per million output tokens. Batch processing on the same two models is priced at $4 USD per million input tokens and $20 USD per million output tokens. For comparison, their standard rates are $8 for base input and $40 for output, so fast mode is double and batch is half.